A developer at a betting-ads reseller tried to catch large welcome offers with a regex for dollar amounts. It misses figures printed inside the banner image, and her extraction schema has no field for the size of a bonus.

The Python pipeline in the Claude Cookbook guide "Content policy enforcement with Claude" handles this with a derived field, a fact that Claude judges during extraction by following a prose instruction. When `compile_single_rule` compiles a sentence, it reuses existing derived fields where they fit and can create a new one. For a sentence about bonuses over $1000 it created this field (judge text shortened):

```json
"signup_bonus_over_1000": {
  "type": ["boolean", "null"],
  "judge": "Look at the headline, body copy, and all text in the creative image. Answer true if ...",
  "source_policy": "custom"
}
```

Rules that depend on the field are marked `"uses_llm_fields": true`, so she can see which ones rest on model judgment. The example is synthetic and is not compliance guidance.